**Defense Access for Individuals: Credential Management**

Credential Management for an individual's Defense Access grant in Anthropic's Cyber Verification Program (CVP) bars static or long-lived credentials, including API keys, from being used to access the model by December 15, 2026, the Cutoff Date. Claude Code, Claude Console, and claude.ai authenticate through OAuth. Programmatic access for workloads, where it is offered, must use Workload Identity Federation.